"User-controlled" is how the Model Context Protocol (MCP) describes its prompts, the templates a server exposes to clients. The term means that prompts are offered with the intention that the user can explicitly select one for use. It describes who decides when a prompt is used. It does not describe who writes the prompt, since the content of an MCP prompt is defined by the server.